**The per-server `timeout` field in Claude Code MCP configuration**

`timeout` is a field that you add to a single Model Context Protocol (MCP) server's configuration entry in Claude Code to limit how long that server's tool calls can run. The value is in milliseconds and must be at least 1000. It caps the entire call, so the limit applies even while the server is reporting progress. For that server, it overrides `MCP_TOOL_TIMEOUT`, the environment variable that sets the limit across servers.